**The `pricing` block of `gateway.yaml`**

`pricing` makes the Claude apps gateway meter spend at contracted rates instead of USD list price. It takes a `multiplier` and a list of `overrides`, each with `upstream`, `model`, `input`, `output`, `cache_read` and `cache_write`. The block requires either an `admin:` block or a `managed:` policy. When `managed:` is present, signed-in clients receive the same rates. The numbers below are placeholders, not real contract prices.

```yaml
pricing:
  multiplier: 0.85
  overrides:
    - { upstream: anthropic, model: claude-sonnet-4-6, input: 3.30, output: 16.50, cache_read: 0.33, cache_write: 4.125 }
```